**I'm new to the Compliance API. The Security posture results tell me who attested, but I only see something starting with `user_`. How do I find the person's name?**

The `attested_by` object in the response of `GET /v1/compliance/organizations/{organization_id}/security_posture` identifies the attester by user ID alone. It has a `type` of `user_actor` and a `user_id`, with no name or email address.

For those details, call the List organization users endpoint, which gives the name and email address of each current member, and match on the ID. The same ID also links to the activity record: the `user_id` in `attested_by` equals the `user_id` of the `actor` on the attestation activity.